A customer support manager comes back from a day off, hears that something went off in Sisense about ticket volume, and wants to know what triggered it and which numbers were involved.

Sisense MCP, the connector that links Claude to Sisense analytics, lets her check her Pulses from the conversation. A Pulse is a Sisense item that can fire and send notifications. Through the connector she can see what fired, why it fired, and the data behind it.

One warning applies if she decides to test it again. Running a Pulse on demand sends its notifications if it fires. The connector never creates, edits or deletes dashboards, widgets, models or data, yet an on-demand run can still have this visible effect, so she should expect the notifications to go out if the Pulse fires.